**What `"member_removed"` means for a Claude Code Security scan project**

`"member_removed"` is one value of the `action` field on the Compliance API activity `claude_code_security_scan_project_member_updated`, returned by `GET /v1/compliance/activities`. It covers revoked access to a Claude Code Security scan project, but it does not always mean that access was lost. A member who becomes the project's owner is recorded with this same value and keeps access as the owner. The change of owner has its own entry, `claude_security_scan_project_ownership_transferred`.